# Worked example: offering Claude Opus 4.8 through the Claude apps gateway

A platform team wants Claude Opus 4.8 on its Claude apps gateway, with Anthropic and Amazon Bedrock as upstreams, the places inference requests go. Three parts of `gateway.yaml` are involved.

**Upstreams.** The `anthropic` provider takes `auth.api_key`, while `bedrock` takes a `region` and `auth: {}`.

**Model entry.** Every item in `models` has an `id`, a `label`, and an `upstream_model` map that gives the ID each upstream uses.

**Policy.** A managed policy lists the permitted models in `availableModels`.

```yaml
upstreams:
  - provider: anthropic
    auth:
      api_key: ${ANTHROPIC_API_KEY}
  - provider: bedrock
    region: us-east-1
    auth: {}

models:
  - id: claude-opus-4-8
    label: Claude Opus 4.8
    upstream_model:
      anthropic: claude-opus-4-8
      bedrock: us.anthropic.claude-opus-4-8

managed:
  policies:
    - match: {}
      cli:
        availableModels: [claude-opus-4-8]
        enforceAvailableModels: true
```

With `enforceAvailableModels: true`, the Default picker option is drawn from the policy's own list and not from the built-in default, so choosing Default doesn't return a 400. Because the key sits in the catch-all `match: {}` policy, a group policy such as one for `contractors` inherits it.

Other providers need these keys and IDs for the same model:

| Provider | Upstream keys | `upstream_model` value |
| - | - | - |
| `mantle` | `region`, `models` list, `auth: {}` | `anthropic.claude-opus-4-8` |
| `anthropicAws` | `region`, `workspace_id`, `auth.api_key` | `claude-opus-4-8` |
| `vertex` | `region`, `project_id`, `auth: {}` | `claude-opus-4-8` |
| `foundry` | `resource`, `auth: { use_azure_ad: true }` | your deployment name |